**Request body of `validate_repository`**

`validate_repository` in the Claude Enterprise Plugins API takes a JSON body with two fields. `repository_url` is required and holds the `https://` URL of a public repository on github.com. `ref` is optional and holds either a branch name or a full 40-character commit SHA. Omitting `ref` or sending `null` selects the branch a synchronization would read, which is usually the repository's default branch. In the Python SDK:

```python
client = anthropic.Anthropic()

report = client.organization.plugin_marketplaces.validate_repository(
    repository_url="https://github.com/example-org/claude-plugins",
    ref="release-candidate",
)
```